To return a Claude Managed Agents deployment (a configured instance of an agent) to manual-only operation, clear its cron schedule by sending null for it in an update. To change the timing instead, send a complete new schedule, since the new one replaces the old in full:

```json
{"schedule": {"expression": "0 9 * * 1-5", "timezone": "America/Los_Angeles", "type": "cron"}}
```

Both actions use the `schedule` parameter of Update Deployment, the beta Claude API endpoint at `POST /v1/deployments/{deployment_id}`.